`/matter-intake`, the skill that records new matters in the litigation-legal plugin of Anthropic's claude-for-legal repository, closes with an offer to run `/legal-hold --issue` when no hold has been issued yet. According to the plugin's `legal-hold` skill, the condition is checked against the matter's row in the matter log `_log.yaml`:

```
legal_hold.issued == false
```